**MCP tools loaded upfront in Claude Code**

Upfront loading is how Claude Code handles MCP tools when tool search is off or unavailable, for example on Google Cloud's Agent Platform models earlier than Opus 4.5, Sonnet 4.5, and Haiku 4.5. The definitions then sit in the system prompt layer of each request. The prompt cache is invalidated when a server connects or a dynamic tool update adds tools. It is also invalidated when you deliberately remove a tool, such as with a deny rule or by disabling its server in `/mcp`.